**Q: A customer just emailed me a set of plan sheets. Where does Anthropic's proposal-builder skill have Claude start?**

With the title block. For drawings and plan sheets, the proposal-builder skill in Anthropic's Small Business plugin tells Claude to read that part of the sheet before anything else and check four items: the revision, the date, the scale, and whether the drawing is issued for construction or is preliminary. The reason is that plans can be replaced by later revisions, and pricing an outdated one means pricing work the customer may no longer be asking for. The skill puts it this way: "A quote against a superseded revision is a quote against the wrong job."